After you enable Claude's PR Steward for a bot, the pull requests that the bot already had open don't get an automatic start right away; PR Steward can begin on them following the bot's next push. Pull requests opened by `github-actions[bot]` don't get an automatic start either, even when that account is listed in `.claude/skills/steward/SKILL.md`. To skip the wait in the first situation, or to get PR Steward going in the second, have someone with write access comment `@claude steward`.